With a week left before release, Henrik must decide which image decoders to bundle in his desktop assistant, which shows small pictures beside the tools that connected servers offer. Each decoder adds work, and he wants to know the minimum.

The Model Context Protocol (MCP) specification, version 2026-07-28, sets that minimum for clients that support rendering `icons`, the visual identifiers that servers expose. Such clients MUST support at least `image/png` and `image/jpeg` (and `image/jpg`), both regarded as safe and universally compatible. They SHOULD also support `image/webp`, a modern and efficient format, and `image/svg+xml`, which is scalable.

SVG requires security precautions, because a file MAY contain executable content such as embedded JavaScript. Henrik therefore has to ship PNG and JPEG support, should add WebP and SVG, and may sanitize SVG files before rendering or disallow that file type.